A team is discussing some work in a thread and wants Claude to begin on it right from that conversation. One person mentions `@Claude` in the channel or thread, and a new Claude Code cloud session is spawned for the task rather than the request going to anyone's already-running local session. The feature behind this mention-to-session flow is Claude Tag.